**The inline map form of `mcpServers` in a Claude Code plugin**

The inline map is the form of the `mcpServers` key that defines MCP servers directly in a Claude Code plugin's manifest, `plugin.json`. Each key in the map is a server name, and each value is that server's config. This manifest fragment declares one server named `deploy-api`, whose `command` is `node` and whose single argument is a script path built from `${CLAUDE_PLUGIN_ROOT}`:

```json
{
  "mcpServers": {
    "deploy-api": {
      "command": "node",
      "args": ["${CLAUDE_PLUGIN_ROOT}/server.js"]
    }
  }
}
```